With a demo two days away, the engineer behind a wedding-seating planner wants to skip any preliminary checks and launch the complete test suite against the Claude API right now. A teammate remembers the last project, where a miswired scoring step wasted an entire paid run.

The protective step is small: two runs through the whole eval pipeline, which together take minutes. The first is an oracle, made of the reference answers or a variant that should score near 100%. The second is a null baseline, such as empty output, a constant answer, or the majority class.

A failing oracle points to a broken harness or grader, and a null baseline that doesn't fail points to a grader that is too lenient. Done before the first full pass, this pair catches most wiring bugs before they cost a full pass.